**Claude Fable 5 and Claude Cowork: How the Model Fits the System**

In an article dated July 16, 2026, "Working with Claude Fable 5 in Claude Cowork," Anthropic described Claude Fable 5 as its most capable generally available model, built for long-running, complex and asynchronous work. Anthropic says the model is particularly effective at running multi-step workflows on its own for extended periods, testing and evaluating its results along the way. Its examples include deep research that feeds a first-draft memo, due diligence carried out before generating board presentations, and working through a folder to redline multiple contracts.

Claude Cowork is Anthropic's agentic AI system for knowledge work. It is built to turn an objective into finished work. A large job is divided into parts that run at the same time, and each part goes to a subagent, which is a separate instance of Claude that completes its share and reports back. This parallel structure is how Claude gets through large amounts of information quickly. Claude also sets a plan at the start of a large task and can check its own results against that plan as the work proceeds.

The two fit together because Claude Cowork tasks often have dozens of steps, each resting on the one before, and Anthropic says Claude Fable 5 has a wide lead over its other models on long, complex tasks. Anthropic illustrates the point with a budget for next year built from this year's actuals. A run rate misread early would carry into every projection after it. Claude Fable 5 plans the workflow before it begins and checks results as it goes, so it can catch the wrong number while the job is running and correct it.